**I'm new to this. Our plugin needs to connect to our internal search server over MCP. Where do I declare that?**

Put it in a file named `.mcp.json` in the plugin's folder. For plugins that Claude Desktop on 3P loads from the system-wide `org-plugins/` directory, that file lists the plugin's MCP servers by name under an `mcpServers` key:

```json
{
  "mcpServers": {
    "internal-search": { "type": "http", "url": "https://mcp.example.corp", "oauth": true }
  }
}
```

Here `internal-search` is the server's name, and the object after it describes a remote server reached over HTTP at the given `url`, with `oauth` turned on. Each additional server gets its own named entry.